**Worked example: one Poll for Work request and its response**

This example traces a single call to the Claude API's beta Poll for Work endpoint, which fetches work from the queue of a self-hosted sandbox environment. The pre-built environment worker in the SDKs and CLI normally makes this call automatically, so the curl version serves as a reference.

```bash
curl https://api.anthropic.com/v1/environments/$ENVIRONMENT_ID/work/poll \
    -H 'anthropic-version: 2026-10-21' \
    -H 'anthropic-beta: managed-agents-2026-04-01' \
    -H "Authorization: Bearer $ANTHROPIC_API_KEY"
```

The API key travels as a bearer token in the `Authorization` header. Both `anthropic-version` and `anthropic-beta` are optional headers on this endpoint, and here they carry `2026-10-21` and `managed-agents-2026-04-01`.

An example 200 response, with placeholder strings for most values, looks like this:

```json
{
  "id": "id",
  "acknowledged_at": "acknowledged_at",
  "created_at": "created_at",
  "data": {
    "id": "id",
    "type": "session"
  },
  "environment_id": "environment_id",
  "latest_heartbeat_at": "latest_heartbeat_at",
  "metadata": {
    "foo": "string"
  },
  "secret": "secret",
  "started_at": "started_at",
  "state": "queued",
  "stop_requested_at": "stop_requested_at",
  "stopped_at": "stopped_at",
  "type": "work"
}
```

The body is a `BetaSelfHostedWork` object, the resource that represents a unit of work in a self-hosted environment. Two different `type` fields appear in it. The top-level one is `"work"`, while the one nested inside `data` is `"session"` and sits next to a separate `id`. The `state` in this example is `"queued"`. Alongside those are `id`, `environment_id`, `metadata` and `secret`, plus six fields whose names end in `_at`: `created_at`, `acknowledged_at`, `started_at`, `latest_heartbeat_at`, `stop_requested_at` and `stopped_at`.